Leila blocked a news aggregator's domain for her communications team's Slack channel. A colleague then asked Claude to read an article on that site, and Claude opened the page and summarized it. She checked the workspace and the channel and found nothing allowing the domain.

The explanation is which tool made the request. In Claude Tag, a domain block is applied by Agent Proxy to the requests it receives. In an Anthropic-hosted environment, pages Claude opens with its built-in fetch tool follow the environment's network access setting instead, and a block doesn't apply to them.

Leila's channel runs in an Anthropic-hosted environment, so the block alone can't keep the fetch tool away from that host. The environment's network access setting governs which pages that tool opens, so that setting is where she looks next.